The claude-md-improver skill's update guidelines, part of Anthropic's CLAUDE.md Management plugin, count configuration quirks as the fifth kind of content worth adding to a CLAUDE.md file and label them "Environment-specific knowledge." Two sample quirks are shown, one about when certain variables must be set and one about a connection suffix:

```markdown
## Config

- `NEXT_PUBLIC_*` vars must be set at build time, not runtime
- Redis connection requires `?family=0` suffix for IPv6
```